**`PostgresSessionStore` has a `delete()` method, so when does it run?**

*I spotted `delete()` in the Postgres example store for the Claude Agent SDK for Python and figured the SDK calls it once a conversation is over. My rows are all still there, though.*

The SDK doesn't call it automatically. `delete()` is implemented in the reference `PostgresSessionStore` adapter, but it runs only when you invoke `delete_session_via_store()` from the SDK. When it does run, it cascades to subpath rows, which are the rows stored under the same session with a non-empty `subpath` value, so they are removed along with the main transcript. Apart from that explicit call, the adapter never removes rows. For time-based expiry, add a scheduled `DELETE` on `mtime` or partition the table by `mtime`.